Is the number in the sample still the latest? Chiara wonders this while adding AI-written lot descriptions to a Java app for a fish market, where a colleague pasted a dependency line into chat with no date on it.

For the Anthropic Java SDK, which calls the Claude API, Maven Central is the place to check. The current version is listed under the artifact `com.anthropic/anthropic-java`, at `https://central.sonatype.com/artifact/com.anthropic/anthropic-java`.

The Claude API quickstart's build files fix the version at 3.27.0, whichever tool is used. In Gradle's `build.gradle.kts` it's the last part of the coordinate:

```kotlin
implementation("com.anthropic:anthropic-java:3.27.0")
```

In Maven's `pom.xml` it has its own element:

```xml
<dependency>
  <groupId>com.anthropic</groupId>
  <artifactId>anthropic-java</artifactId>
  <version>3.27.0</version>
</dependency>
```

Chiara looks up the artifact on Maven Central and compares what it lists with the 3.27.0 in her build file.